When accuracy matters in AI-generated classroom material, a teacher should evaluate the output. Two practices serve that evaluation: marking claims to verify and requesting citations. A science teacher reviewing an AI-drafted informational text, for example, can flag the factual statements that need checking. Claude Academy's "AI Fluency for K-12 Educators" course files this evaluation under Discernment and states that Discernment isn't optional.